An energy-audit dashboard already displays Claude's chat replies, and its developer is sketching a second parser for answers about inspection reports, expecting a special document format. None is needed. When the Messages API answers a question about a PDF, it returns a regular `message` object whose `role` is `assistant`. A sample reply from `claude-opus-5-6`, with the text shortened:

```json
{
  "id": "msg_01Hfp8YuFjQ55VgWbpdHDehB",
  "type": "message",
  "role": "assistant",
  "model": "claude-opus-5-6",
  "content": [{"type": "text", "text": "The key findings include..."}],
  "stop_reason": "end_turn",
  "usage": {"input_tokens": 45000, "output_tokens": 300}
}
```

The analysis lives in `text` blocks inside `content`, which the dashboard renders as usual. Token consumption is under `usage`, split into `input_tokens` and `output_tokens`, so the developer can log both per report. The counts shown belong to this one example.